**Can an existing bucket be reused for agent files?**

A bucket that already stores other data doesn't qualify, and neither does one that is public or has rules for locking, archiving, or deleting objects. On AWS, a bucket outside the account of the server's identity also misses the requirements. A Kubernetes deployment of self-hosted Claude Managed Agents needs a private, dedicated bucket without such rules to act as its file store, the storage that turns on the Files API preview.